Devin is an autonomous AI software engineer that the company Cognition built in early 2024, when the basic mechanics of an agent barely held together. It takes on work that engineers never quite get to, such as codebase migrations, the backlog of bugs and features that keep slipping. Cognition's customers for Devin range from high-growth startups to Fortune 500 companies, so the code it writes has to be reliable and production-ready. A small bug introduced quietly can cause real problems downstream.